**Too long for the window, too dependent on early results**

Clearing old tool results makes room in a long Claude API workflow, but later steps may still need facts from them. An agent partway through changing many files, for instance, has to know which edits are already done. Claude can record a summary of the completed changes in files and read it back once the results are gone. That takes the memory tool enabled alongside context editing (beta). On Claude Opus 5.6 and Claude Sonnet 5.6, which get no API warning before clearing, verify the saves by testing.